To add a custom kind of UI state (persistent, structured application data) under the email-agent demo's design, a developer writes a TypeScript template file next to examples like `financial-dashboard.ts`, `package-tracker.ts` and `task-board.ts`. The UI State and Components Specification in the anthropics/claude-agent-sdk-demos repository puts those files in `agent/custom_scripts/ui-states/`. Logs for UI state have their own location, named by date: `agent/custom_scripts/.logs/ui-states/{date}.jsonl`.